**Before and after: retiring a hand-written review loop**

A team asked an agent for a spreadsheet, sent the result to a reviewing prompt of their own, pasted the critique back, and repeated until someone was satisfied. Outcomes, a beta feature of Claude Managed Agents (beta header `managed-agents-2026-04-01`), move that cycle into the session. An outcome states what the finished result should look like and how its quality is measured, and the agent evaluates and revises its own work toward that target.

*The reviewing prompt.* A grader takes over this job, and nobody on the team builds or configures it. Defining the outcome causes the harness to provision one automatically. The grader has a context window of its own, so the choices that the main agent made while building the spreadsheet do not color the verdict.

*The copy-and-paste step.* The grader compares the artifact with the rubric, a markdown list of scoring criteria, and explains which criteria passed or failed, or confirms that the rubric is satisfied. That explanation goes back to the agent as input for the next iteration.

*The loop counter.* The optional `max_iterations` field replaces it. Leaving the field out gives 3, and the highest accepted value is 20.

*The kickoff message.* The event that defines the outcome also starts the work, so the team sends no additional user message:

```json
{
  "type": "user.define_outcome",
  "description": "Build a DCF model for Costco in .xlsx",
  "rubric": { "type": "file", "file_id": "file_01..." },
  "max_iterations": 5
}
```

Here `description` names the task, and the required `rubric` points to a file that was uploaded earlier through the Files API.